**The shared table of connector call shapes in Anthropic's small-business plugin**

Anthropic's small-business plugin, published in the GitHub repository anthropics/knowledge-work-plugins, reaches outside services such as Gusto, HubSpot and Intuit QuickBooks through connectors. Some connector calls fail when built the obvious way and succeed when shaped differently. The plugin collects these in one plugin-wide table, `shared/connector-call-shapes.md`. The file is explicit that none of the entries is a bug: each is a shape that the connector requires and that the tool description does not make obvious. Claude is told to read a connector's row before making the first call to that connector.

One question comes before any row: which entry to call. A connector can be registered twice, once as the business owner's own entry and once as the plugin's manifest copy. The copy is named `small-business:<manifest key>`, and its tools carry the prefix `mcp__plugin_small-business_`. Claude is to call whichever entry is authorized and to prefer the owner's when both are. If the plugin copy refuses a call while the owner's entry is live, the connector still counts as connected. That refusal is no reason to take a skill's degradation path or to ask the owner for exports. The full rule lives in `connector-neutrality.md` under "One connector, two registrations".

The table grows from experience. When a call fails on shape and succeeds on retry, the new row goes into the shared file and not into a single skill, so that every skill touching the connector gets the fix at once. The file covers shape only. Behaviour traps belong in the connector's own trap file, for example `quickbooks-report-traps.md` or `gmail-inbox-traps.md`.